# Briefing for Administrators: Sign-in, Traffic and MCP in Claude Code 2.1.336 for VS Code

**Scope.** This briefing covers four changes to the VS Code extension of Anthropic's Claude Code in release 2.1.336 that affect how it signs in and connects.

**Organization sign-in restarts chats at once.** After a user signs in to an organization managed in Anthropic's Enterprise Admin Console, open chats restart, and they do not wait for background tasks to finish. A notice tells the user by name which tasks stopped.

**The panel waits for the sign-in check.** The panel now holds for the result of Claude Code's sign-in check. Someone using an API key no longer sees the sign-in screen first. Someone who is signed out sees the chat view until the check answers.

**One variable now limits two features.** The variable is:

```
CLAUDE_CODE_DISABLE_NONESSENTIAL_TRAFFIC
```

While it is set, voice dictation is unavailable in the extension. Cloud sessions can also be refused once a chat has started, and the changelog directs users to open them on claude.ai/code.

**MCP dialogs are clearer.** These are the dialogs for the MCP servers and claude.ai connectors that Claude uses. When a plain command line is pasted into the Command field, the dialog splits it. The sign-in for a claude.ai connector says how it ends. In the interface that the changelog calls the "new look", the page for a server displays that server's scope and address.